**Q: I'm new to Claude Code and came across a plugin called "MCP Apps" on the Claude marketplace. Is it just some unvetted upload, and what does it do?**

It isn't unvetted in that sense: the Claude marketplace marks the MCP Apps plugin as Anthropic verified. As for its purpose, the listing describes it as a "Claude Code skill for building MCP Apps with interactive UIs." In other words, it is meant to be used with Claude Code, and the apps it helps you build are MCP Apps that have interactive user interfaces. You can find the listing at claude.com/marketplace/plugins/mcp-apps.